**Q: I'm new to this plugin, so bear with me. Our routings list times in minutes but the closed-job actuals come out in hours. Will data-consolidate convert them so they line up?**

No, it leaves them unconverted. In the Claude for Manufacturing plugin, data-consolidate joins routings (the operations for a part) and operation actuals from closed jobs into one dataset. When a routing is in minutes and the actuals are in hours, the skill tells Claude to flag both rows and convert nothing in the dataset.

This is a specific case of a wider rule for mismatched units: when units differ between sources, Claude is to flag the difference and not sum the values. The data quality report lists each time-unit flag with both units named.